The Verisk XactRestore plugin, which connects Claude to Verisk's XactRestore for natural-language estimating, is powered by pricing and material data from Xactware. Its Claude marketplace listing uses the phrase "Powered by Xactware's pricing and material data" to introduce what Claude can do in XactRestore, including adding and adjusting line items and surfacing pricing details.